A C# program that calls the Claude API needs a `.csproj` file and a reference to the Anthropic SDK package before it can compile. The standard route to both begins by creating a console project with `dotnet new console`. Next comes `dotnet add package Anthropic`, which brings in the official Anthropic C# SDK. After that, the developer writes the request code in `Program.cs` and starts the program with `dotnet run`.